What if a field that is normally a plain string turned up in some other shape? The developer of a hiking-trail description service asks this while hardening his Claude API code, and he drafts a routine that turns the value into text and re-parses it into his own class.

The Anthropic Java SDK does that conversion directly. A property's underscore-prefixed method returns a `JsonField`, its raw JSON value. When the value isn't the documented type, `asUnknown()` combined with `convert(...)` tries to deserialize it into a custom class:

```java
import com.anthropic.core.JsonField;
import java.util.Optional;

JsonField<String> id = client.messages().create(params)._id();

Optional<MyClass> myObject = id.asUnknown().map(value -> value.convert(MyClass.class));
```

`MyClass` is the class that he defines, and `params` is the request's `MessageCreateParams`. The last line belongs after checks of `id.isMissing()` and `id.isNull()`, which cover an absent property and a literal null.